A mobile banking app team stores a list of GitHub repositories in a file and pushes it to a Bundle so Claude can work with them. A push fails with `400`, and the developer needs to know which of the many lines to inspect.

Repository errors in the Claude Tag API, a beta for Claude Enterprise organizations only, have status `400` and come from a request that contains an added repository entry. "Added" has an exact meaning: the entry isn't in the same list in a current read.

The list matters. A Bundle has `repositories` for write access and `read_only_repositories` for read-only access. An entry that a current read shows only in `read_only_repositories` counts as added when you send it in `repositories`.

To debug, read the Bundle's repositories now, compare each list with the one you sent, and check `error.details.error_code` for the cause.